A product manager at a company on the Claude Team plan tries to send a chat to a new designer who started this morning. The invite isn't possible, and she can't find a public link option as a fallback either.

Both results follow from how sharing works on Claude Team and Enterprise plans. Chat sharing stays inside the organization unless an admin turns on the setting Share chats externally, and public links, which let anyone with the link view a chat, aren't available on these plans.

The designer is a coworker, but until he becomes a member of the company's Claude organization he counts as outside it. The product manager can wait until he is a member and invite him then, or ask an admin to turn on Share chats externally, which permits invites to people outside the organization.